A facilities manager would like staff to request room repairs inside Zoom chat: type a short command, fill in a few boxes, pick a colleague and a time from menus, and press a button to confirm. Plain messages posted as a person will not cover that.

For interactive work like this, the partner-built Zoom plugin's Team Chat skill (in Anthropic's knowledge-work-plugins repository) points to the Zoom Chatbot API, where messages are sent under a bot's identity. The skill lists its key features as rich message cards (headers, images, fields, buttons, forms), custom `/commands` that trigger webhooks, interactive buttons with webhook callbacks, form submissions that collect user input, dropdown selects (channel, member and date/time pickers), and LLM integration with models such as Claude or GPT.

To build it, her developer needs a General App (OAuth) in the Zoom App Marketplace. The skill warns that Server-to-Server OAuth apps lack the chatbot feature.